**Q: Zoom Meeting SDK, Windows, Custom UI. Share render is hidden. What makes it appear?**

The share render's listener does it, in the `onSharingSourceNotification(unsigned int nShareSourceID)` callback. In the Windows Custom UI example of the partner-built Zoom plugin in anthropics/knowledge-work-plugins, a value of `nShareSourceID` greater than 0 triggers three calls on the `ICustomizedShareRender`: it sets the share source ID, sets the view mode to `CSM_FULLFILL`, and shows the render. Any other value hides the render.

```cpp
void onSharingSourceNotification(unsigned int nShareSourceID) {
    if (nShareSourceID > 0) {
        pShareRender->SetShareSourceID(nShareSourceID);
        pShareRender->SetViewMode(CSM_FULLFILL);
        pShareRender->Show();
    } else {
        pShareRender->Hide();
    }
}
```